**Q: If I turn off auto mode in Claude Code's HIPAA example settings, is there any other key I need to leave alone?**

Leave `strictPluginOnlyCustomization` in place. The HIPAA settings example README in the anthropics/claude-code repository advises that an organization setting `disableAutoMode` to `"disable"` keep that key as well. The reason is subagent files: user and project subagent files can declare their own permission mode, and `strictPluginOnlyCustomization` stops those files from loading. The key has a cost that the README says to tell developers about before deployment, since it also stops their own skills, commands, and agents from loading.